When RNA and ATAC data in a multiome analysis show different numbers of cells, some cells are missing from one modality, and restricting the analysis to common cells resolves it. When MultiVI training is unstable, imbalanced modalities are to blame, and normalizing feature counts is the remedy. Both diagnoses come from the troubleshooting table that the scvi-tools skill, in the bio-research plugin of anthropics/knowledge-work-plugins, includes in its MultiVI reference.